The sending Claude product's key coverage decides which encryption key applies to MCP requests and responses on a Claude Enterprise MCP tunnel. This differs from the tunnel's own data. With customer-managed encryption keys, tunnel names and certificate authority (CA) certificates added while the key is active use the organization's key, whereas the MCP traffic follows whatever coverage applies to the Claude product that sends it.